**What exactly is Subtext? I saw it in the Claude marketplace and can't tell what it's for.**

Subtext is a session replay product designed for AI agents rather than for people. Session replay means recording what happened in a user's visit to an application so that it can be examined later. Subtext appears as a plugin in the Claude marketplace at claude.com/marketplace/plugins/subtext-connector, where it describes itself as "session replay built for agents instead of humans." After you connect it, your Claude agents can open real production sessions and investigate them directly. Nobody has to scrub through a timeline, and there is no video to watch, because the agent examines the session itself.